**Our customer-managed key has been disabled for a while and Claude requests already fail. Deleting it now can't make things worse, right?**

It can. A disabled customer-managed encryption key (CMEK) is in the Unavailable state, which you can leave by re-enabling the key. Deleting it moves it to Deleted, a state that's reachable from Unavailable just as it is from In use. Anthropic keeps no copy of your key, so it can't recover the protected data or undo the action for you. The same holds if you schedule the key for deletion in your key management service (KMS) or destroy its key material. Leave the key disabled if anyone might need that data again.